Output pricing on the Claude API is set at five times input pricing for Claude Haiku 5.5, Claude Sonnet 5.5, Claude Opus 5.5, Claude Fable 5.2, and Claude Fable 5.1. Output tokens are the ones the model generates, and input tokens are the ones sent to it. Because the generated side is the expensive side on these five models, an instruction asking for a shorter answer reduces the bill directly.